**A missing limit doesn't stop the work**

Dele leads the help desk at a shipping company. He drafted a notice telling staff that Claude Desktop would refuse to run if their computer's Claude Code settings overrode company policy. That notice would be wrong.

When the policy status check in Claude Desktop 5.1231.0 or later finds that a policy limit is missing from the Claude Code managed settings applied on the device, the session continues. Claude Desktop reports the problem instead:

* **In a Code session**, as a message. Sessions in the Claude tab show none.
* **On the device**, as a warning in `main.log` and in the diagnostic report.
* **On the collector**, as a `desktop_local_policy_check_failed` event, if `otlpEndpoint` is set and `otlpDesktopLogLevel` isn't `off`.

Because nobody is locked out, Dele's team should watch these places and not wait for tickets about blocked sessions.